A Claude Sonnet 5.5 conversation whose history was altered won't always fail. If the tool list, the system prompt or a prior message differs from when a preserved thinking block was produced, the request fails the history-editing check, yet the 400 (``Invalid `signature` in `thinking` block``) might or might not be returned while `prefix_mismatch_behavior` is unset. That setting lives inside `thinking.block_binding`, needs beta `thinking-binding-controls-2026-08-01`, and comes with a condition on Claude Sonnet 5.5: thinking must be on for `block_binding` to be accepted.